# How to limit what Claude does in the Code tab on Claude for Government

Admins of Claude for Government can narrow Claude's reach in Claude Desktop's Code tab with four settings.

1. **Decide whether Claude may use the Terminal panel.** Find **Terminal panel tools** under Integrations, where release 2026.10.07.1 added it. While it is on, which is the default, Claude can run commands in the Code tab's Terminal panel and can open, list or stop the panel's tabs. It is off while Shell commands is off.

2. **Account for the effect of a blocked command.** Release 2026.10.21.1 changed the Code tab so that, while **Blocked shell commands** lists any command, the member is asked before each command that Claude runs in the Terminal panel. One entry in the list is enough. The prompt appears even in bypass-permissions mode or Auto mode, so tell members who use those modes to expect it.

3. **Confine file reads.** Turn on **Block reads outside workspace folders** under Sessions and access, a setting from release 2026.09.25.1. Claude's file tools in a Claude Desktop Code session then cannot read outside the session's project folder and the Allowed workspace folders.

4. **Stop scheduled work if you don't want it.** The **Scheduled tasks** setting under Config > Product availability arrived in release 2026.10.14.1 and is on by default. Turning it off halts scheduled tasks on Claude Desktop 2.110.0 or later. It affects Cowork as well as Code, so check with Cowork users first.